**A colleague just moved teams. How do I put her into the new team's group in Claude Enterprise programmatically? Do I send her email address?**

Send her `user_id`. The Admin API endpoint `POST /v1/organizations/rbac_groups/{rbac_group_id}/members` adds an existing organization member to a group by that ID, and it needs an Enterprise Admin API key with the `write:rbac_groups` scope. In the Python SDK:

```python
client = anthropic.Anthropic()

member = client.beta.organization.rbac_groups.members.add(
    "rbac_group_01UvWxYzAbCdEfGhIjKlMn", user_id="user_01AbCdEfGhIjKlMnOpQrSt"
)

print(f"email: {member.email}")
```

The response is an `rbac_group_member` object containing `rbac_group_id`, `user_id`, `email` and `created_at`. If you only know her address, the Admin API's member endpoints let you look members up by email first.